Ahead of a first meeting with a new client, a consultant wants background: what the company does, what other names it goes by, who competes with it and which businesses it is tied to.

S&P - Deterministic Retrieval, the Claude marketplace plugin that Kensho built for S&P Global data, lists a group of tools whose names cover company information:

```
get_info_from_identifiers
get_company_other_names_from_identifiers
get_company_summary_from_identifiers
get_company_description_from_identifiers
get_competitors_from_identifiers
get_business_relationship_from_identifiers
```

Going by the names, there are separate tools for a summary and for a description, along with tools for general info, other names, competitors and business relationships. The listing counts company-specific research among the uses for which it calls the plugin ideal, and the consultant's preparation is that kind of work.